An event planner sends a finished bid, then spots a wrong headcount and has no file she can change. Her client, meanwhile, printed it and lost track of which pages belonged together.

The proposal-builder skill in Anthropic's Small Business plugin tells Claude to deliver every proposal as both DOCX and PDF, every time. The customer wants the PDF, and the owner sometimes needs to edit.

Its other formatting rules are these:

- The owner's logo and colors appear when available from the template or brand assets.
- Numbers in the price table are right-aligned, with currency formatted as currency.
- The footer carries page numbers and the proposal number, so pages don't get separated.
- The signature block goes on its own page if the document runs past two pages.